# Design note: approvals and self-updating scheduled tasks in Claude Code Desktop

A local scheduled task in Claude Code Desktop usually runs with nobody watching, so a permission prompt can stall it until someone answers in the run's session. Two kinds of approval matter when planning such a task.

**Saved approvals.** The usual preparation is to click **Run now** on the task's detail page, which starts the task right away with no wait for its scheduled time. You watch for permission prompts and select "always allow" for each, and later runs skip most of those prompts. The saved tool approvals for a task are listed in its **Always allowed** panel, where you can inspect them and revoke any you no longer want.

**Self-updates.** A task can rewrite its own schedule or prompt by calling `update_scheduled_task`, an MCP (Model Context Protocol) tool. This capability comes with a condition: you click **Run now** and approve the call each time. A design in which a task retunes its own timing overnight, unattended, doesn't fit that condition.

Consider a test-suite task whose prompt says to switch itself to a weekly schedule once a release has shipped. The workable plan is to start the task with **Run now** after the release and approve the `update_scheduled_task` call when it appears. A later self-update needs the same two steps again. If you already know the change you want, the **Edit** form on the detail page makes it directly.